Two chores threaten to eat the time a bookkeeper hopes to save with Claude Cowork: rearranging a new intercompany workbook so it looks like the one reviewers know, and clearing dozens of tiny differences worth a few cents each.

Two practices produce a better draft. For layout, she drops last month's recon workbook into the working folder, and Cowork matches its tab structure, column names and tie-out cells. For the small differences, she sets a rounding threshold by adding a line to her reconciliation prompt:

```
treat anything under $25 as rounding
```

With that instruction she is not clearing pennies by hand. It pairs with a prompt that sorts differences into timing, rounding and true breaks, since the threshold tells Cowork what belongs in the rounding group.